**Q: Getting `UnsupportedMCPValueError` from the Anthropic Python SDK's MCP helpers. What causes it?**

The error means that a Model Context Protocol (MCP) value passed to a client-side conversion function, such as `mcp_message` or `mcp_resource_to_content`, isn't something the Claude API supports. Three kinds of input can trigger it:

- an unsupported content type
- an unsupported MIME type
- a resource link

Check which of these your value contains. If it is a resource link, resolve the link with your MCP client first and convert afterwards. The same failure appears as `UnsupportedValueError` in the Go SDK and as `AnthropicInvalidDataException` in the Java and C# SDKs.